**Avoiding a duplicate Claude Tag Bundle after a timeout**

When an attempt to create a Claude Tag Bundle times out or ends in a 5xx error, the advice in Anthropic's API reference is to wait briefly and list the organization's Bundles with `GET /v1/organizations/claude_tag/bundles` before resending. The reason is that `display_name` does not have to be unique among Bundles, so a repeated request makes a second one. This caution applies to Create Bundle in the beta Organization API:

```
POST /v1/organizations/claude_tag/bundles
```